`shopping_agent.executor` is the module that executes the tools of storefront-mcp-server, the MCP server for a hosted shopping agent in the `anthropics/commerce-agents` repository. Each connection gets one executor, and as a result one provenance record, which is the record that gated cart writes such as `add_to_cart` depend on. The server lists every tool under the description and input schema held in the tool registry. A hosted agent consequently sees the same tool contract as the repository's other two paths.